**Which substitute for forced tool choice applies to me?**

*A teammate says "use JSON outputs," another says "use strict tools." We set `tool_choice` to `tool` on Claude Opus 4.8. Who's right for Claude Fable 5.2?*

Both are describing valid replacements. Claude Opus 4.8 and Claude Opus 5 accept forced tool choice (`tool_choice` of `any` or `tool`), while Claude Fable 5.2 rejects either value with a 400 error. You can switch to `auto`, add an explicit instruction to use the tool, and mark tools `strict: true`. Alternatively, you can use JSON outputs.

Check one condition first. If your organization has customer-managed encryption keys, Claude Fable 5.2 offers neither strict tool use nor JSON outputs. In that case, stay on `auto` with the explicit instruction and validate the tool input in your code.